**Does headquarters' switch take down our job?**

A farm-equipment maker's telematics team runs its own Claude Console organization under the company's Claude Enterprise parent, the organization that centralizes identity, SSO, and SCIM. Headquarters announces it will stop activity recording, and the team's developer wonders whether his nightly export will die.

His linked organization has Enterprise Frontier Safeguards, so the Compliance API stays on for it even when the parent organization turns it off.

The export keeps working within limits. While the parent's Compliance API is off, he needs a credential restricted to his own organization, and only certain endpoints respond, including the Activity Feed:

```
GET /v1/compliance/activities
```

The transparency log, Safety Cases and Safety Notices, and flagged message endpoints also work. Endpoints for users, groups, roles, chats, files, and projects return errors. Activities belonging to the parent, such as members' sign-ins and group changes, aren't recorded.